`high` effort is the minimum to use for most intelligence-sensitive workloads on Claude Opus 4.7. `medium` is the step down for cost-sensitive workloads, and `max` is justified only when evals show measurable headroom at `xhigh`. Claude Opus 4.8 follows the same guidance, and on that model a move to `medium` or `low` should come only after measuring that the lower level holds quality on your evals. Effort controls token spending and is set with `output_config.effort` in the Messages API.